**Claude built /manager-review, but it fills in our template a bit wrong. Can I fix it before rolling it out, and what do managers get when I share it?**

You can fix it in conversation, since the first version of the skill is a starting point. In Claude Cowork, tell Claude what to change, such as how it quotes your rating language or fills in your template:

```
Edit the /manager-review skill with my feedback.
```

Then save the updated skill, and it runs with your standards from then on. This takes a few minutes of conversation.

The skill carries your framework, rating language and template. Sharing it with teammates lets every people manager run the same process, so calibration compares reviews written against the same bar.